Whether you're working in a browser or on a phone, you can permanently remove your Claude account yourself. In a browser you do it at claude.ai, and on a phone you use one of the Claude mobile apps, Claude for iOS or Claude for Android. Certain situations require reaching out to Anthropic's support team instead; your account settings will say so if yours is one of them.